`ant profile activate <name>` sets the active profile of the Claude Platform `ant` CLI, the stored sign-in used by commands that don't name one. A typical use follows `ant auth login --profile other-ws`, since that sign-in makes `other-ws` active:

```bash
ant profile activate default
ant --profile other-ws models list
ANTHROPIC_PROFILE=other-ws ant models list
```

The first line returns to the day-to-day profile. Each of the other two uses `other-ws` for that single command, and commands run later still use `default`.